An airline's crew-scheduling agent can ask the host program to swap two pilots' shifts. The developer already skips the swap when a request has been refused, but out of politeness the code sends back a short note reading "not permitted," so that every request gets a reply.

That note should go. In Managed Agents, a custom tool is one that the client application executes, and each call arrives as an `agent.custom_tool_use` event. The application first reads the event's `evaluated_permission`. The value `deny` carries two prohibitions: the tool is not executed, and no custom tool result is sent for that call. A refusal message delivered through `client.Beta.Sessions.Events.Send` as `OfUserCustomToolResult` would be an answer, so it is ruled out too.

Teams that let the Go SDK's beta session tool runner (`NewToolRunner`) execute tools should stay on the latest SDK, because an older runner can run a denied call.